A gym's class-booking chat shows "Hi! Which class interests you?" when it opens and sends that line as the first entry in `messages`. It also ends each request with a partial assistant reply, `{`, to push Claude into answering in JSON. Both habits cause trouble.

In the Claude API, the first message must have the role `user`. An `assistant` message in first position returns a 400, so the greeting stays out of that slot.

The trailing partial reply is called assistant prefill. Claude Haiku 5.5 returns a 400 for it, which catches code carried over from Haiku 4.5. On Claude Haiku 5.5 the `messages` array should end with a user turn, and structured outputs handle the JSON format.

```json
"messages": [
  { "role": "user", "content": "Book me into Tuesday yoga." }
]
```